**I assumed Claude's cloud browser stays mine until I press the hand-back button. Can I just close the panel and come back later?**

Closing the panel gives the browser back to Claude. Besides selecting "Hand back to Claude" ("Hand back" on iPhone and Android), there are two ways control returns: you close the browser's panel, or a time limit runs out.

That matters if you've signed in somewhere. Claude stays signed in to that site in the chat or task and can act as you, so if you don't want that, sign out before closing the panel or stepping away. Include any account you signed in with, such as Google or Apple. The cloud browser runs on Anthropic's servers and is in beta on Pro, Max, and Ultra plans.